An industry analyst tracking a developer-tools company wants to know whether its AI plans stopped at a trial or were meant to grow. For GitLab, Anthropic's Claude Enterprise case study points to growth on two fronts. GitLab was eager to integrate Claude further into its products through the Anthropic API and to drive adoption of Claude internally.

Taylor McCaslin, GitLab's product lead for AI and ML tech, saw the GitLab–Anthropic partnership as a key driver of that future. McCaslin said: "Anthropic is a leader on the model development front, particularly at the speed of releasing models. The models are constantly getting better, faster, and cheaper." The analyst should log the plans as GitLab's stated intentions at the time of the case study, and the praise as McCaslin's opinion.